**Hi! I'm new to scheduling things in Claude Code. My `/loop` job keeps pausing to ask whether it can run one of my skills. How do I let it go on its own?**

Check whether that skill declares `allowed-tools` or hooks. Starting with Claude Code 2.1.325, both scheduled tasks and `/loop` ask for approval before they run a skill that declares either one. To let a particular skill run unattended, add a rule of the form `Skill(name)` to `permissions.allow`, putting your skill's name in place of `name`. With that rule in place, the loop or scheduled task can run the skill with nobody there to approve it.